**Design note: hooks for unattended Claude Code runs**

*Goal.* Long Claude Code runs often proceed with nobody watching. A rule that Claude usually follows is not enough in that setting, so the important rules move into hooks. A hook is deterministic code that Claude Code executes at a fixed event, which makes the rule hold on every occasion.

*Cost.* Each hook has to be written and registered in a settings file. That small investment up front is repaid the first time a hook catches something on an unobserved run.

*Scope.* The design reaches past auto-formatting and covers three points in the loop:

- PreToolUse, which fires before a tool call, guards tools.
- Stop, which fires when Claude wants to end its turn, gates the turn and can refuse until a condition is met.
- SessionStart with the `compact` matcher carries state across a compaction.

*Why compaction needs its own hook.* Much detail disappears when Claude Code compacts a long conversation. A SessionStart hook matched on `compact` runs immediately afterwards, and its printed output re-enters the context. PostCompact was rejected for this role because SessionStart with `compact` is the event that actually returns output to the conversation.

*Chosen configuration.*

```json
{
  "hooks": {
    "SessionStart": [
      {
        "matcher": "compact",
        "hooks": [{ "type": "command", "command": "git status --short" }]
      }
    ]
  }
}
```

After every compaction, this hook runs `git status --short` and hands Claude the list of uncommitted changes. No JSON is required, because SessionStart adds plain text to context when the command exits 0.